**How a Zoom Video SDK session signature is built in Next.js**

In the Next.js examples of the Zoom plugin, a partner-built Claude plugin, the signature that a client uses to join a Zoom Video SDK session is a JWT (JSON Web Token). It is generated on the server with the `jsrsasign` library, imported under the name `KJUR`.

Three inputs go into the token. The header is `{ alg: 'HS256', typ: 'JWT' }`. The signing secret is read from the `ZOOM_SDK_SECRET` environment variable. The payload has six fields: `app_key` holds the value of `ZOOM_SDK_KEY`, `tpc` holds the session topic, `role_type` holds the requested role and falls back to 1 through `role || 1`, `version` is fixed at 1, and `iat` and `exp` set the time window. The `iat` value is the current Unix time in seconds less 30, and `exp` lies two hours after `iat`.

With the App Router, this logic sits in `app/api/signature/route.ts`. The file exports an async `POST` function, which takes `topic` and `role` from the JSON request body and answers with the signature:

```typescript
import { NextRequest, NextResponse } from 'next/server';
import KJUR from 'jsrsasign';

export async function POST(request: NextRequest) {
  const { topic, role } = await request.json();

  const iat = Math.floor(Date.now() / 1000) - 30;
  const exp = iat + 60 * 60 * 2; // 2 hours

  const header = { alg: 'HS256', typ: 'JWT' };
  const payload = {
    app_key: process.env.ZOOM_SDK_KEY,
    tpc: topic,
    role_type: role || 1,
    version: 1,
    iat,
    exp,
  };

  const signature = KJUR.jws.JWS.sign(
    'HS256',
    JSON.stringify(header),
    JSON.stringify(payload),
    process.env.ZOOM_SDK_SECRET!
  );

  return NextResponse.json({ signature });
}
```